Wendell installs septic systems, and each job involves a permit routine peculiar to his trade. Looking through the 44 skills in Anthropic's Small Business plugin, which span finance, sales, marketing, operations and hiring, he asks why nothing covers his routine.

The plugin's `build-agent` skill addresses his case directly. It describes itself as what keeps the plugin from having to ship every industry's workflow. In its words, "No catalog can cover a septic contractor's permit routine or an insurance agency's carrier commission reconciliation. Those owners can build them." Wendell can walk through his permit routine with Claude, or describe it, and `build-agent` turns it into a named, reusable skill he asks for by name. The skill's description calls this "how a business gets a workflow nobody shipped for them."